**Small history cleanups that break later requests**

Changing an old message or compacting the conversation on the client may look harmless, yet on Claude Fable 5.2 such edits invalidate the thinking blocks that follow the changed content. The safe pattern only appends, and it passes back all `thinking` blocks exactly as received, whether or not they are empty, together with tool results during tool use. If your code assembles `messages` by hand, run it against `claude-fable-5-2` to look for such edits. The entries to resolve are labeled `prefix_binding_mismatch`.